**Q: We have a lot of groups on Claude Enterprise, and I'd rather automate than click through a dashboard. I believe the analytics data and the spend limits can both be handled programmatically. Do I have that right?**

Yes, and each job has its own API. The Analytics API provides the same data that Claude Enterprise admins get from the new analytics features, which include usage and cost by group and user. The Admin API handles the control side: it lets admins script spend limits across many groups. For your setup, that means reading usage and cost data through the Analytics API and scripting the group spend limits through the Admin API.